Marisol runs a small bookkeeping practice. One afternoon in claude.ai she described her month-end checklist to Claude, saved the result, and has used it ever since. A friend in the same trade asked whether she could put it in Anthropic's directory so that other people could find it, and Marisol went looking for a way to send it straight from her account.

It can't go in that way. What she made is a plugin, a package of skills, commands, and connectors, built through **Add > Create with Claude** in claude.ai or the Claude desktop app. Such a plugin lives only on her account, while Anthropic's directory reads plugins from a GitHub repository. To be listed, the plugin first has to become a folder of files. Marisol gets those files from the conversation where Claude made the plugin, pushes them to a public GitHub repository, and submits them.